**Code review: a `toolPolicy` for a managed MCP server in Claude Desktop on 3P**

The change adds a `toolPolicy` to one `managedMcpServers` entry. The tool names are examples.

```json
"toolPolicy": {
  "*": "blocked",
  "search_tickets": "allow",
  "close_ticket": "ask"
}
```

**Names.** A `toolPolicy` sets `"allow"`, `"ask"` or `"blocked"` per tool, keyed by the name the server lists. Please confirm that both names match the server's listing.

**The wildcard.** Blocking `"*"` and adding exact `"allow"` entries for approved tools is a supported deny-by-default posture, and it holds in Code sessions too. Do not reuse the pattern on a marketplace plugin's own server. There the wildcard `"blocked"` outranks an exact `"allow"`, so `search_tickets` would stay blocked.

**`search_tickets` and mods.** A mod is code that a plugin runs inside Claude Code. Approval prompts and the safety classifier's review in Auto mode cover the calls Claude makes, and Claude Code applies neither to a mod's calls. A mod can therefore call a tool set to `"allow"`, or one with no policy entry, without the user's approval. If mods must not call `search_tickets`, change it to `"ask"` or `"blocked"`.

**`close_ticket`.** With `"ask"`, Claude needs approval on every call, and the user cannot approve it for the session or longer. The value also stops a mod's own calls. One gap remains: a plugin's hook can answer the prompt for the user. Turning off user hooks, so that only hooks from Claude Code managed settings run, addresses that.